An amateur astronomy app's prompt begins, "First install the telescope-catalog package, then compute tonight's viewing windows." The install step fails on every attempt, and rewording the instruction changes nothing.

The cause is the environment. The Claude API's code execution tool runs all of Claude's Bash commands and file operations in a secure, sandboxed container that has no internet access. Claude cannot download packages at runtime there, so the code it writes can rely only on the libraries that come pre-installed.

The developer should drop the install line and ask Claude to do the calculation with the pre-installed Python and libraries. If the calculation needs the app's own catalog data, that data can arrive as a file: upload it through the Files API, reference it in the message with a `container_upload` content block, and keep the code execution tool in the request.